Consider a fallback banner added to `system` during a model switch and left there afterward. When the conversation returns to the model that produced its `thinking` blocks, the Claude API's preserved-thinking prefix check finds altered context and the blocks no longer verify. Giving each model its own fixed prompt can cause the same break. Rebuilding `system` and `tools` is safe only at a new conversation, a reset the user invokes, or a post-compaction request carrying no thinking blocks, and these points are called declared boundaries.